DECLINE is the verdict that the `/ip-legal:invention-intake` skill, in the ip-legal plugin of Anthropic's claude-for-legal repository, gives when one of its screens hits a fatal flag. The skill names five such flags: the invention is barred by a disclosure over 12 months old with no foreign rights concern, plainly obvious, plainly abstract under Alice (the US § 101 eligibility standard), outside the company's technology areas of interest, or fundamentally undetectable with no trade-secret path. The reason has to be stated clearly.